Aggregated figures need to stand apart from the individual line items in a financial model, and bold type on the numbers is the required way to do it. The rule reaches beyond the rows that are listed by name, because those lists are declared non-exhaustive: whatever row holds a total, a subtotal or a summary calculation, anywhere across the model, gets bold numerical values. The requirement comes from `references/formatting.md` in the 3-statement-model skill of Anthropic's GitHub repository anthropics/financial-services.